Dialogue scripts for a role-playing game's towns are generated ahead of time, and some need to run past 128K tokens. The studio's developer currently splits each script into several Claude Haiku 5.5 calls and glues the parts together, since 128K tokens is the output limit on the synchronous Messages API.

Nobody is waiting on these scripts live, so the Message Batches API is an option, and it offers a higher ceiling in beta. Sending this beta header raises the limit to up to 300k output tokens:

```
output-300k-2026-03-24
```

The header applies on the Message Batches API for these models: Claude Haiku 5.5, Claude Opus 5.5, Claude Opus 5, Claude Sonnet 5.5, Claude Sonnet 5, Claude Opus 4.8, Claude Opus 4.7, Claude Opus 4.6 and Claude Sonnet 4.6. Synchronous Messages API calls to Claude Haiku 5.5 stay capped at 128K tokens.